**What does the Claude API report back when it clears thinking blocks?**

It adds an entry to `context_management.applied_edits` in the response. For thinking block clearing, the context editing strategy that removes thinking from earlier assistant turns, the entry has three fields:

```json
{
  "type": "clear_thinking_20251015",
  "cleared_thinking_turns": 3,
  "cleared_input_tokens": 15000
}
```

`type` names the strategy that produced the entry. `cleared_thinking_turns` counts the thinking turns removed, and `cleared_input_tokens` counts the input tokens removed. Read this sample as 3 turns of thinking cleared, amounting to 15,000 input tokens. In a streamed response, the entry arrives with the final `message_delta` event. Context editing is in beta and uses the `context-management-2025-06-27` header.